Priya runs operations for a small team that uses Confident AI, and she would rather handle its projects, members, roles and keys through code than by hand. She wants to know whether the Claude marketplace has anything for this kind of administration.

It does. Confident AI Client is a plugin in the Claude marketplace, listed at claude.com/marketplace/plugins/confident-ai-client. According to its listing, it provides skills for programmatic management of Confident AI through the Confident AI Admin SDK, whose name is `confidentai`.

The listing names six things these skills cover: organizations, projects, members, roles, governance policies and API keys. That list includes everything Priya wants to manage, so she can look up Confident AI Client in the marketplace and expect its skills to do that work through `confidentai`.